**Recording who joined and left a Zoom meeting**

Attendance tracking pairs each arrival with a later departure. On arrival, signalled by `meeting.participant_joined`, the `user_id`, `user_name`, `email` and `join_time` from `payload.object.participant` are saved with the status `in_meeting`. On departure, signalled by `meeting.participant_left`, the saved entry is matched by `user_id` and updated:

```javascript
const p = state.participants.find(p => p.user_id === participant.user_id);
if (p) {
  p.leave_time = participant.leave_time;
  p.status = 'left';
}
```

The partner-built Zoom plugin in anthropics/knowledge-work-plugins splits this work between `handleParticipantJoined` and `handleParticipantLeft` in its "Meeting Details with Event Subscription" use case.